# Design note: administrator control over tools and MCP servers in Claude Desktop

Two October 2026 releases changed which tools and Model Context Protocol (MCP) servers administrators govern, and when users are asked.

**The local-server switch reaches further.** In third-party (3P) deployments, v3.1623.0 (2026-10-20) widened `isLocalDevMcpEnabled`. The value `false` began also stopping local MCP servers from plugins, including the organization's marketplaces; from Claude Code's `managed-mcp.json` when they use `${VAR}`; and, in Code, from Claude Code's own configuration files. Remote servers and servers in the org-plugins directory kept running. Version 3.1623.4 (2026-10-22) narrowed the `managed-mcp.json` case: a server with `${VAR}` only in its `env` values runs, while a variable in its command or arguments still stops it.

**Built-in tools are fully addressable.** In the same 3P release, `builtinToolPolicy` started accepting any built-in tool name that Claude Code publishes. An entry for `LSP` or `CronCreate` was previously dropped and is now retained.

**Managed connectors can carry an image.** Also in v3.1623.0 for 3P deployments, `managedMcpServers` entries, remote or local, gained an optional `icon` so users can distinguish connectors. It holds a base64 `data:` URI of a PNG or JPEG, 4,096 characters at most.

**A managed import skips confirmation.** Version 2.42304.0 (2026-10-15) changed the import from Claude (third-party) where device management turned it on. Each local MCP server used to wait until the user confirmed its command and settings. After the change, Claude adds the local servers and starts those that were on, installs the desktop extensions and uploaded plugins that the organization allows, and, where skill creation is allowed, uploads skills that grant tools or declare hooks, all unprompted. Organizations under the HIPAA restriction get none of these.